**I assumed the `k12-lesson-plan-creation` skill would swap in an easier passage for my struggling fourth-grade readers. Isn't that how its ELA lessons handle a hard text?**

No. Anthropic's `k12-lesson-plan-creation` skill rules that out for grades 3–5 English language arts lessons. Its first non-negotiable for the band is complex text for all students. Access to the text is scaffolded through re-reading, discussion and vocabulary, never through an easier substitute, so struggling readers work with the same passage as their classmates. Two more non-negotiables apply to the band: the lesson uses text-dependent questions only, and students write before speaking in every discussion.